Mei is building an internal timeline that shows how each background document in her company's Claude Security projects came about. She has been tying the moment of creation to a draft by comparing timestamps, and the guesses are sometimes wrong.

Timestamps are unnecessary here. In the Claude Compliance API activity feed (`GET /v1/compliance/activities`), the activity `claude_security_knowledge_document_created` records a new knowledge document in a scan project, and its `memory_version_id` field names the document version that the change produced. That ID links the event to the document's version history. An abridged activity looks like this:

```json
{
  "type": "claude_security_knowledge_document_created",
  "memory_id": "mem_...",
  "memory_version_id": "memver_..."
}
```

The field is optional and nullable. It is absent in the rare case that no version identifier is available for the change, so Mei's code must also accept a creation event without it.